"Continue automatically at usage limit" in Claude Code gained a stopping condition in version 2.1.326, dated November 16, 2026. If your login changed or ended during the wait, the feature stopped and showed a notice. It sent nothing in that case. Either event, a changed login or an ended one, was enough to cause the stop.